An hour into an incident, a wedding-planning marketplace has shut off the breached link between Claude and its vendor-availability server, and two people are wondering what comes next. That link is an MCP tunnel in Claude Enterprise. Once an Owner has archived it and the engineer has stopped the tunnel stack, four stages remain, in a fixed order:

1. An Owner removes the custom connectors that point at the tunnel domain, unless they're already gone.
2. You notify your Anthropic account team and investigate, which includes rotating OAuth tokens and secrets and reviewing logs.
3. You delete the stored credentials, after setting aside an evidence copy if your security team needs one.
4. The Owner and the engineer set up a new tunnel with new tokens and a new certificate authority (CA).

A new tunnel is required because archiving is permanent.